Fix, replay, confirm, and only then touch production enforcement. A team hardening its agent for preserved thinking on Claude Mythos 5.1 through the Claude API first repairs each history edit that breaks thinking blocks, one cause per change. It then replays its captured conversations and looks for any newly dropped blocks from those repaired causes; the number must be zero. With that result and an explicit sign-off, one standalone final change remains: choosing `"error"` or the stopgap `"drop_block"` for `prefix_mismatch_behavior`.